A document that sits at a web address can be uploaded to the Claude API from the stream that Java opens on its URL. In the Anthropic Java SDK, `URI.create(...).toURL().openStream()` supplies the `InputStream`, and a `MultipartField<InputStream>` pairs it with a filename and a content type before `client.files().upload(params)` sends it.

```java
import com.anthropic.core.MultipartField;
import com.anthropic.models.files.FileMetadata;
import com.anthropic.models.files.FileUploadParams;
import java.io.InputStream;
import java.net.URI;

FileUploadParams params = FileUploadParams.builder()
    .file(MultipartField.<InputStream>builder()
        .value(URI.create("https://example.com/path/to/file").toURL().openStream())
        .filename("document.pdf")
        .contentType("application/pdf")
        .build())
    .build();

FileMetadata fileMetadata = client.files().upload(params);
```